Zoom starts out enabled in the Claude Messages API's computer toolset, as do all its other members. Changing that is done through `configs.zoom.enabled`, because `enable_zoom` is a single-tool option that a toolset entry does not have. The same is true of `display_number`.

```json
"configs": { "zoom": { "enabled": true } }
```

Apart from `configs`, only `type` and `cache_control` are fields of this entry, which is named `ComputerToolset20260801`.